**What exactly is a plugin in Claude Desktop? My agency uses Claude for Government and I keep seeing the word.**

A plugin is a package. In Claude Desktop for Claude for Government, installing one gives Claude a set of added capabilities in a single step. The kinds of things a plugin can carry include skills, slash commands, sub-agents, and hooks. Hooks are the parts that run on your machine at defined points during a session.

If you want to know what a particular plugin contains, go to **Plugins** in the sidebar, open one you have installed, and look at what it provides.